**The common fields of a Notion block**

A block in the Notion API always has the same outer shape, according to the API reference in the notion-api skill of Anthropic's claude-tag-plugins repository. Each one has `object: "block"`, an `id`, a `type`, a `has_children` flag, a `created_time` and a `last_edited_time`. It also has one more key whose name matches the value of `type`, and that key holds the payload. A block whose `type` is `paragraph`, for example, keeps its content under a key called `paragraph`:

```json
{"type": "paragraph", "paragraph": {"rich_text": [...]}}
```